**I thought the only way to delete a chat in the Claude iPhone app was to back out to the list and long-press it. Is that right?**

Touching and holding a conversation in the chat list works, but it isn't the only route. Claude for iOS also lets you delete the conversation you currently have open. Tap the "⋯" button in the top right corner, tap "Delete," and then confirm. You don't need to return to the chat list first. This applies to Claude for iOS on Anthropic's consumer products, such as Claude Free and Claude Pro.